Choosing CIDR ranges for a tunnel deployment follows one rule: pick the narrowest ones that include all of the MCP servers. Those ranges go in `upstream.allowed_ips`, which belongs to the proxy in the MCP tunnel stack on Claude Platform (research preview). The setting deserves care because the proxy relies on it as its main protection from server-side request forgery, known as SSRF.